**Q: We lean heavily on prompt caching with Claude Haiku 4.5 and are trialing Claude Sonnet 5.6 and Claude Fable 5.2. Can I reuse the same cache-read ratio in my forecast?**

Each of those three models needs its own ratio. A prompt cache read is priced as a share of the model's base input price, and the share falls into three tiers. It is 2.5% on Claude Fable 5.2, Claude Mythos 5.2, Claude Fable 5.1 and Claude Mythos 5.1. It is 5% on Claude Opus 5.6, Claude Opus 5.5, Claude Sonnet 5.6 and Claude Sonnet 5.5. Other models, Claude Haiku 4.5 among them, pay 10%. Your forecast should use 10% for Claude Haiku 4.5, 5% for Claude Sonnet 5.6 and 2.5% for Claude Fable 5.2.